Two developers at a mobile app shop compare notes. On Yuki's machine the team's setup script runs while she is still typing her first request. On Ben's, it waits until he presses send.

Both use Claude Desktop on 3P (third-party), where a new session can start early, during the typing of the first message, and run its `SessionStart` hooks then. Whether that happens depends on version and session type. Tasks can start early in Claude Desktop 19.56994.0 or later. Code sessions can start early in 19.28495.1 or later, in a folder on the device that the user already trusts.

Ben can check three things besides his version: whether he already trusts the folder, whether the worktree option is on, and whether the session goes through a corporate launcher. A Code session with the worktree option on, or through a corporate launcher, still starts at the first message.